**Sandbox claims, `Retain` storage classes and the key at removal**

A sandbox claim that remains when Claude Managed Agents sandboxes are removed from Kubernetes keeps its volume, which is why the removal of a `cma-sandboxes` install includes `kubectl -n cma delete sandboxclaims --all`. A storage class with the `Retain` policy keeps the backing disk as well. The environment key needs a decision of its own: revoke it unless the environment is moving elsewhere.